When sandbox code can't yet give up another organization's API key or access token, an admin can, where the feature is available, let those credentials work in `limited` Claude Managed Agents (beta) sandboxes. Calls rejected for every organization's key still have to move, and so do calls that trigger a Claude Code routine in another organization, trusted or not. The setting is **Trusted organizations for sandboxes**; add only organizations you trust with everything in your sandboxes. Keys admitted this way should later be treated like your session organization's own: their remaining calls move out and the keys are removed, vaulted or not.